**Is the `ce-plugins` beta header mandatory when validating a marketplace archive?**

It is optional. Validate Plugin Marketplace Archive, in the Plugins API for Claude Enterprise organizations, accepts the header `anthropic-beta: ce-plugins-2026-09-01` but does not require it. The condition is that a request without the beta header must send the `anthropic-version` header, so you can't leave out both. This request to `POST /v1/organizations/plugin_marketplaces/validate_archive` omits the beta header and supplies the version, with an Admin API key that has `read:plugins` or `write:plugins`:

```bash
curl https://api.anthropic.com/v1/organizations/plugin_marketplaces/validate_archive \
    -H 'Content-Type: multipart/form-data' \
    -H 'anthropic-version: 2026-10-21' \
    -H "Authorization: Bearer $ANTHROPIC_API_KEY" \
    -F 'archive=@/path/to/archive'
```